# Code review: keeping a team's /ship and /steward commands in Claude Code

**The change.** A team has its own `/ship` and `/steward` commands, which clash with Claude Code's built-in pull request commands of the same names. The author deleted `.claude/skills/steward/SKILL.md` and added this to the project's `.claude/settings.json`:

```json
{
  "skillOverrides": {
    "ship": "off"
  }
}
```

**Comment 1: this override hits the wrong command.** `"ship": "off"` turns off the team's own `/ship`. Any `skillOverrides` entry like that has to come out before the built-ins are disabled.

**Comment 2: use the environment variable.** Both built-in commands need to go, and Claude Code v2.1.331 or later handles that with one setting:

```json
{
  "env": {
    "CLAUDE_CODE_DISABLE_SHIP": "1"
  }
}
```

**Comment 3: the location is right.** In the project's `.claude/settings.json`, the entry applies to everyone who starts a session in the project's top folder. Someone who wanted it only for themselves would add it to their user settings file. Either way, restart Claude Code afterward.

**Comment 4: restore the deleted file.** PR Steward reads `.claude/skills/steward/SKILL.md` as instructions, and so does the watch, which is Claude's ongoing work on an open pull request. The file isn't what triggers messages about a custom `/steward` failing to load. Those point to some other skill or command named `steward`, here the team's command.

**Comment 5: one check before merging.** With the file restored, the repository has both a command named `steward` and that `SKILL.md` file. After the restart, verify which of the two runs.